An operations engineer at a freight company has an equipment manual saved on disk and wants Claude to answer questions about it. His first draft puts the file path where the document's data should go, and he wonders if that is right. It is not the form the block takes. According to the Claude Cookbook PDF notebook, published on August 15, 2023, base64-encoded bytes are the format required for the PDF document block, the message content that carries a PDF to the Claude API. Base64 is a way of writing binary data as text, so he converts the file in Python before sending it:

```python
import base64

with open("manual.pdf", "rb") as pdf_file:
    binary_data = pdf_file.read()
base64_string = base64.standard_b64encode(binary_data).decode("utf-8")
```

The resulting `base64_string` becomes the `data` value in the block's `source`, beside `"type": "base64"` and `"media_type": "application/pdf"`.